**Several outputs in one `tool_result`**

In Claude Messages API tool use, results match `tool_use` blocks one for one. When Claude wraps a weather lookup and a time lookup in a single call to a batch meta-tool, there is only one block to answer, so both outputs have to share one `tool_result`. The Claude Cookbook batch tool notebook (March 5, 2025) runs each wrapped invocation, gathers the outputs in a Python list called `results`, and merges them into a newline-separated string:

```python
return "\n".join(results)
```

The meta-tool is named `batch_tool`, and the helper that does the running and joining is `process_tool_with_maybe_batch`.